A head of legal operations, deciding whether her team may use an AI drafting step, asks for its non-negotiable limits and what happens when a request runs into one.

The policy-redraft skill in the `regulatory-legal` plugin of Anthropic's anthropics/claude-for-legal repository lists six hard guardrails, which it calls "the load-bearing rules":

1. The output is a proposal, not an edit, and never overwrites a source policy.
2. Claude never closes the gap in the tracker on producing a redraft.
3. Applying the redraft to the policy is out of scope.
4. The policy version is confirmed before redrafting.
5. Each edit is the smallest possible.
6. `[verify]` tags on unverified items are carried into the redraft.

If any of them would be violated, the skill tells Claude to stop and ask.